**How long is the opening overview in the research-agent `/summarize` output supposed to be? I heard it's a single paragraph.**

You heard correctly. The research-agent demo in Anthropic's anthropics/claude-agent-sdk-demos repository has a `/summarize` slash command that condenses the saved research notes, and the first part it asks for is headed "Executive Overview (1 paragraph)". Three things have to fit into that paragraph: what was researched, the key findings at a glance, and the bottom-line takeaway. Longer treatment belongs elsewhere in the summary. The ranked list of findings goes under Key Insights, and the account of each research note goes under Detailed Findings by Topic.